**Create and edit files** is the Claude setting that lets Claude run code. In some accounts the same setting is labeled **Code execution and file creation**. It is one of the settings to check when setting up Claude Science, Claude's set of plugins and interactive viewers for research. Without it, Claude Science can't run analyses or skills in chats.